A sales operations manager knows her company has already written about a certain rival, and that reps often mention it in team channels, but she wants that inside knowledge included in a fresh analysis. The competitive-brief skill in Anthropic's product-management plugin (anthropics/knowledge-work-plugins) draws on internal material when the right tools are connected.

If a knowledge base tool is connected, the skill tells Claude to search for existing competitive analysis documents, find win/loss reports or sales battle cards, and pull prior competitive research. If a chat tool is connected, it tells Claude to search for competitive mentions in sales or product channels and to find recent deal feedback involving competitors.

Both searches depend on the connection; the skill refers to these tools by the placeholders `~~knowledge base` and `~~chat`, and points to CONNECTORS.md for checking which tools are connected. They sit alongside web search in the research step.